**How many Claude models have the fast option, and which ones are past the preview stage?**

Five models have fast mode, the faster inference configuration that Claude Platform sells at premium pricing, and four of them carry the status "available". Those four are Claude Fable 5.2, Claude Mythos 5.2, Claude Opus 5.6 and Claude Opus 5.5. The other status is "research preview", which applies to Claude Opus 5.

A status holds only on the platforms that list the model, and none of the five is listed everywhere. For example, Claude Opus 5.6 is missing from the Claude API, Claude Opus 5.5 is missing from Claude Models on Google Cloud (Google managed), and Claude Fable 5.2 and Claude Mythos 5.2 are missing from Microsoft Foundry (hosted on Azure). Claude Opus 5 appears on the Claude API alone.